Cancelling a Claude Pro, Max, or Ultra subscription, or deleting the account, does not bring back money spent on pay-as-you-go credits for use past the plan's limits, and credits that were already consumed are not refunded. Local legal requirements and fraud cases are exceptions, and a few account transitions, like moving a personal account to an organization, refund credits bought directly from Anthropic. Otherwise, the rule is that usage credit purchases are non-refundable.